Passkeys and security keys already set up on a device, and an identity-provider session the user already holds, are available when the user approves AWS access for Claude Desktop on 3P with Amazon Bedrock. They work because the browser step takes place on the host and not in the sandbox. This is a property of in-app AWS sign-in through IAM Identity Center.